**Q: If Claude API fast mode returns a 429, the worst case is that one request runs at normal speed, correct?**

Not necessarily. A 429 is the rate-limit response, and falling back to standard speed after one can carry a second penalty. Prompt caching reuses a previously processed prefix of your prompt. If fast and standard speed don't share cached prefixes, the fallback request also meets a cold cache, and its uncached input adds to the time to first token.

Two things decide your exposure, and both come from the Fast Mode documentation: how fast mode (the `speed` field on a request) is rate-limited, and whether the two speeds share cached prefixes. Look those up first, then design the 429 handling around the answers instead of assuming the cache carries over.